**Keeping unattended sessions moving past a risky delete**

An unattended Claude Code session cannot continue while a prompt waits for a person who is not there. To keep such sessions going, the release of October 22, 2026 (version 2.1.309) replaced one prompt with an immediate denial that carries a rewrite hint. The deletion does not run as written. This applied in VS Code and the Desktop app under bypass permissions mode, and the commands covered were dangerous uses of `rm` and `rmdir`.